Before a document is filed, sent or relied on, it meets an explicit gate; that is one of four guardrails described for Anthropic's legal plugins. The others are surfacing jurisdiction assumptions, attributing a source to each citation, and defaulting conservatively on privilege and subjective legal calls. All four follow from the rule that plugin output is only a draft for a lawyer to review. The claim comes from the README of Claude for Legal, in the repository anthropics/claude-for-legal.